**Organization policy for new workspaces in Enterprise Frontier Safeguards**

Enterprise Frontier Safeguards (EFS), a beta feature of Claude Platform, is turned on one workspace at a time in the Claude Console. An organization that wants future workspaces to use EFS controls can add an organization-wide policy that selects their settings. This step of setup is optional.

A policy can express several kinds of requirement. Under **Who reviews flagged cases?**, it can require that Anthropic Human Review is on or that it is off. It can demand customer-owned storage, meaning a bucket of the organization's own, or a customer-managed key, meaning an encryption key that the organization creates in its own key management service and registers with Anthropic. It can also go further and name one specific bucket or key.

The control lives on the Data retention page of the Claude Console, at platform.claude.com/data-controls/retention. An administrator selects **Organization** at the top of that page and finds **Policy for new workspaces**. The same place serves for setting a policy the first time and for changing it later.

The policy looks forward. It governs new workspaces, and workspaces that already exist keep their settings when it is set. To bring an existing workspace under EFS, you turn EFS on for that workspace by switching to it at the top of the Data retention page and selecting the **Enterprise Frontier Safeguards** card. The Default Workspace can't use EFS.

Anthropic enforces the policy by refusal: a request to create or change a workspace in a way that breaks the policy is refused.